**Troubleshooting: 400 errors under `limited` networking in Claude Managed Agents**

An environment is the template from which a Managed Agents session's container is built. When its network policy is `limited`, outbound traffic is denied until it is opted in, and two common omissions produce a 400.

**Symptom 1: creating a session returns a 400 that names blocked hosts.**

The agent declares MCP servers that the environment does not permit. The flag `allow_mcp_servers` is `false` unless it is set, so a `limited` environment does not open those endpoints automatically. Either of two fixes works:

- Set `allow_mcp_servers: true`. This permits the MCP server endpoints configured on the agent, with no need to list them in `allowed_hosts`.
- Add the domain of each MCP server to `allowed_hosts`.

If the second fix seems to have been applied already, check the spelling of the entries. A bare hostname matches that exact host only, so `example.com` does not cover `www.example.com`. The pattern `*.example.com` covers all subdomains but leaves out `example.com` itself.

**Symptom 2: a request that uses `packages` returns a 400.**

Here only one fix exists. Under `limited` networking, `packages` requires `allow_package_managers: true`. That flag also defaults to `false`, and turning it on permits registries such as PyPI and npm. Putting the registry's hostname in `allowed_hosts` does not satisfy the requirement, which is where this case differs from the MCP one.

A block that clears both errors:

```json
{
  "networking": {
    "type": "limited",
    "allow_package_managers": true,
    "allow_mcp_servers": true
  }
}
```